**Reference card: where retrying refused Claude batch requests is supported**

*What the pattern is.* A Claude Message Batch runs many Messages API requests asynchronously. When a safety classifier declines some of them, no server-side fallback takes over, because batches don't have it. The application collects the refused requests itself and sends them to another model. This card gives the platforms and models that Anthropic lists for that pattern.

*Platforms.* All seven are marked stable:

- Claude API
- Amazon Bedrock
- Amazon Bedrock (bedrock-runtime)
- Claude Platform on AWS
- Claude Models on Google Cloud (Anthropic managed)
- Claude Models on Google Cloud (Google managed)
- Microsoft Foundry

*Models, grouped by family.* Twelve model IDs are listed as supported:

- **Claude Fable:** `claude-fable-5-2`, `claude-fable-5-1`, `claude-fable-5`
- **Claude Mythos:** `claude-mythos-5-2`, `claude-mythos-5-1`, `claude-mythos-5`
- **Claude Opus:** `claude-opus-5-6`, `claude-opus-5-5`, `claude-opus-5`
- **Claude Sonnet:** `claude-sonnet-5-6`, `claude-sonnet-5-5`
- **Claude Haiku:** `claude-haiku-5-5`

*Reading the lists.* Fable, Mythos and Opus have three entries each, Sonnet has two and Haiku has one. The version suffixes differ between families: Fable and Mythos share `-5`, `-5-1` and `-5-2`, while Opus runs `-5`, `-5-5` and `-5-6`. Amazon Bedrock appears twice, once plainly and once as bedrock-runtime, and Google Cloud also appears twice, once for each party that manages it. Match the exact ID and the exact platform name when comparing a deployment against these lists.